**How to tell that a mention was received**

An emoji appearing on a channel message a few seconds after someone typed `@Claude` is the sign that the request arrived. Claude Tag adds this reaction to confirm that it has picked the message up. At that point the message has been routed to the session Claude uses at the top level of that channel, known as the channel's own session.